**How Claude knows things nobody typed**

Lucía is a bootcamp student in her first week with Claude Code. She opens a session, asks one short question, and Claude answers with knowledge of the project's conventions that she never mentioned. She wonders whether there is a hidden message type she is supposed to learn to write.

What she noticed is a system reminder. Claude Code acts as the harness, meaning the tools, context management, and execution environment around the model. In that role it adds messages to the conversation to give Claude context, and Claude reads them alongside hers.

Lucía doesn't send system reminders herself. Claude Code inserts them as a session runs, for example when the session starts or when a hook returns text. The conventions in her project's CLAUDE.md file reach Claude this way.